A developer adapting an advisor workflow for her firm faces a basic question: how should the assistant decide whether a system such as the firm's contact database is reachable in the current session?

The prospect-intake skill in Anthropic's Claude for Financial Advisors plugin says Claude's own tools are the check that decides. A system counts as connected and callable if its tools are in Claude's tool list, or if they come back from a `ToolSearch` by the system's own name. Where a session offers `ToolSearch`, a system's tools can be held back until it loads them, so Claude should search by name for each CRM, document store or email system whose tools aren't already listed. Where it isn't offered, nothing is held back and the tool list is complete. The skill also warns against guessing a tool-name prefix, since real connector tool names use opaque prefixes.